**The do skill**

`do` is the memory-aware task runner of Cowork Memory, a Claude marketplace plugin that keeps persistent memory across Cowork sessions. The skill executes a task and uses memory for context while doing so. It is meant for moments when the user says "do X", "implement Y", "fix Z", "build this", "continue working on" or "pick up where we left off".